**GPLv3 section 4: Conveying Verbatim Copies**

Section 4 of the GNU General Public License v3.0 permits conveying verbatim copies of the Program's source code, as received, in any medium. Each copy must conspicuously carry an appropriate copyright notice. Notices that the license and any non-permissive terms added under section 7 apply must stay intact, as must notices of the absence of warranty, and all recipients must get a copy of the license. The distributor may charge any price or no price per copy and may offer support or warranty protection for a fee. THIRD_PARTY_NOTICES.md in anthropics/skills reproduces this license for FFmpeg 7.0.2.